**Shrinking a growing Claude history: clear it or summarize it**

A lengthening conversation can be reduced by summarizing or by clearing. Summarizing that starts by itself at a token threshold, performed by the API within the request, is threshold compaction on Claude Platform. Summarizing at a moment the application picks, with Claude's summary taking the place of earlier messages, is on-demand compaction in the Messages API. Removing chosen items, such as stale tool results or thinking blocks from past turns, is the job of context editing, which is likewise a Messages API feature.